**We're partway through an investigation and I've just started using the Employment Counsel plugin from claude-for-legal. Am I right that the investigation-memo skill isn't only for the very end, and that I can come back to it as things develop?**

Yes. The investigation-memo skill in Anthropic's `employment-legal` plugin names two moments for its use. One is when an investigation is far enough along to write the first cut of the privileged investigation memo. The other is when new data has been added and the existing draft memo needs updating.

In practice, you can run `/employment-legal:investigation-memo [matter name]` once the investigation has progressed enough to support a first draft, and run it again for the same matter after more data comes in, so that the draft reflects the additions.